Latency is the gap between submitting a prompt to a large language model, such as the one behind Claude, and receiving the generated output. Lower latency means faster responses, which is crucial for real-time applications, chatbots and interactive experiences. Several factors can affect it: the size of the model, the capabilities of the hardware, network conditions, and the complexity of both the prompt and the generated response.